**Decision guide: Plugins API or claude.ai?**

The Plugins API for Claude Enterprise organizations handles some administrative work on plugins and leaves other work to claude.ai. This guide sorts common tasks. A marketplace is where plugins are held, an installation setting says who can use an organization-owned plugin, and a share is a member's grant of their own plugin to others.

**Creating a marketplace, connecting it to a repository, or deleting it.** These three actions take place in claude.ai. The API does not perform them.

**Reading marketplaces or setting an organization marketplace's default installation setting.** Use the API. A `plugin_marketplace` object carries an `id` with the `marketplace_` prefix, an `owner` shaped like the plugin's owner (such as `{"type": "organization"}`), a `name`, and a `source` that is one of `manual`, `github`, `gitlab`, or `public_git`.

**Renaming a marketplace.** Neither route applies, since the `name` is fixed for the marketplace's lifetime.

**Seeing who a member shared a plugin with.** Call `GET /v1/organizations/plugins/{plugin_id}/shares` with the `read:plugins` scope. Each target is `organization` (all members), `rbac_group` (a group), or `organization_member` (one named member). The list is sorted by `granted_at` descending and accepts a `target_type` filter.

**Changing a share.** The API only reads shares, and only member-owned plugins have them. The owner changes a share in claude.ai. Whether a listed share grants access depends on that kind of sharing being turned on for the organization in claude.ai.

**Removing an installation setting from an organization-owned plugin.** Send `DELETE /v1/organizations/plugins/{plugin_id}/installation_settings/{target}` with `write:plugins`. Look for the record on the Activity Feed, because the plugin's `updated_at` does not move.